Which thread fired this event? For multiagent threads in Claude Managed Agents, the webhook event itself has answered that question since June 9, 2026. On that date the events whose names match `session.thread_*` started carrying an identifier for the multiagent thread that triggered them. The identifier is found in the field named `session_thread_id`.